**Q: I'm new to Claude Code, on a Windows work laptop. What does "Socket is closed" mean, and do I lose the answer Claude was writing?**

`Socket is closed` means that the connection carrying a streaming response, one delivered while it is still being generated, was closed before the response finished arriving. The most common cause is a corporate proxy on Windows dropping an established tunnel mid-response.

What happens to the answer depends on how far the response had progressed. Claude Code either retries the request, keeps what Claude produced so far, or ends the turn. Versions before v2.1.214 didn't retry this failure at all, and the turn stopped with an error containing `Socket is closed`.